Renewal pods that stay on Argo CD are the only items from the install that may still be listed once a Claude Enterprise MCP tunnel's Secrets have been deleted on Kubernetes. You confirm this with `kubectl -n mcp-tunnel get pods,secrets`. A setup Job that failed earlier, or pods belonging to it, must be cleared along with the Job's objects. One delete command does this by matching the object name `mcp-tunnel-setup`:

```bash
kubectl delete job,sa,role,rolebinding,netpol -n mcp-tunnel \
  --field-selector metadata.name=mcp-tunnel-setup
```